**We put a new proxy in front of Claude Haiku 5.5 and nothing is erroring. How would I notice if it's altering requests so that invalid reasoning gets through?**

Silence isn't proof on Claude Haiku 5.5. When a thinking block fails the prefix check, because `system`, `tools`, or an earlier message changed after Claude produced it, this model may return no error, and the block then reaches Claude and is billed.

To surface those cases on the Claude API, add the `thinking-binding-controls-2026-08-01` beta header to production requests, keep `prefix_mismatch_behavior` unset, and log the `input_transformations` array from each response. The header adds that array and leaves the model's input exactly as it would have been. Any `thinking_mismatch_allowed` entry in your logs marks a block that failed the check and reached the model.